A construction firm copies the deployment directory of one MCP tunnel in Claude Enterprise as the starting point for a second, which will serve its scheduling tool. The developer edits `.env`, runs the Docker Compose setup, and gets `Each tunnel has its own domain`.

The error calls for checking both the tunnel ID and the tunnel domain against the tunnel's page, which an Owner opens from **Organization settings > Tunnels** in claude.ai. On Docker Compose these are `TUNNEL_ID` and `TUNNEL_DOMAIN` in `.env`, which the log calls by their Helm names, `tunnel.id` and `tunnel.domain`. If one differs from the page, she corrects it and runs setup again.

Both values can also turn out to match. That means setup stored a wrong value, and she follows the procedure for correcting the wrong tunnel domain or ID.